**Migration memo: prompt caching after a move from Amazon Bedrock to the Claude API**

*Background.* Three internal applications send the same long system prompt to Claude and rely on prompt caching, which reuses a stored prompt prefix across requests. They run on Amazon Bedrock today. On the Claude API, each one will get its own workspace.

*What changes.* Amazon Bedrock isolates caches by organization only, so no workspace boundary has separated the three applications so far. The Claude API also isolates caches between workspaces. After the move, each workspace builds a cache of its own, and an entry written by one application cannot serve the other two. For later planning, the platforms fall into two groups:

- Separated by workspace as well as organization: Claude API, Claude Platform on AWS, Microsoft Foundry.
- Separated by organization only: Amazon Bedrock, Claude Models on Google Cloud (Google managed).

*What stays the same.* The organization boundary holds everywhere. Another organization that happens to send a word-for-word copy of this prompt never shares a cache with this one. Responses are unaffected too: caching has no influence on output token generation, so a request gets the answer it would have received with caching off.

*Action item.* The least busy application will depend on its own traffic to keep its entry alive, and its requests are sometimes more than 5 minutes apart, which is the default lifetime. It can ask for an hour instead:

```json
"cache_control": {
  "type": "ephemeral",
  "ttl": "1h"
}
```

The 1-hour duration costs more. It is available on every platform that supports prompt caching, so either side of the migration can use it.